**Q: Our platform team wants one latency KPI for every Claude integration in the company. Is that reasonable?**

A single number will mislead you for some of them, because the wait that usually matters depends on the kind of application:

- A chat or agent whose user wants the finished result is judged on the whole task's time.
- A streaming chat or a voice turn is judged on time to first visible output. For voice that means the first text, since a tool call isn't speech.
- A machine caller with a deadline is judged on the whole call at a high percentile, compared against that deadline.
- A job with a finish time is judged on the whole job's wall-clock time at production's concurrency.

Treat these as default assumptions and sort each integration into its row.